**Migration log: scope and counterpart**

Migration log is the name for the record of the database schema change in self-hosted Claude Managed Agents. That change runs before your servers start, so the migration log describes the earliest part of bringing up a release. Its counterpart, the server log, picks up from there and covers what happens afterward. These are the two logs to read when you diagnose a problem in a deployment, whether it runs on Kubernetes or on Docker Compose.